**Chat-level fields in Get chat messages**

Get chat messages, the Compliance API endpoint at `GET /v1/compliance/apps/chats/{claude_chat_id}/messages`, returns metadata about the chat alongside the `chat_messages` array. The top-level fields include `id`, `name`, `created_at`, `updated_at`, `deleted_at`, `href`, `model`, `organization_uuid`, `project_id`, `tags` and `user`. `href` is the URL for viewing the chat in claude.ai. `project_id` can be null. `deleted_at` holds the deletion timestamp for a deleted chat and is null otherwise. When `deleted_at` is set, `name` is empty.